**Why the hill-climb eval runner may refuse to start**

When the eval runner in the `/claude-api hillclimb` workflow declines to begin a round, one cause is an edited harness file. The runner checks whether the grader, the runner script or another listed file executed by the eval command differs from its state at the user's last run with `--approve-harness`. A difference blocks the run. The files under this check are the ones the user named at setup, stored as paths relative to the repository in `_state.json.harness_paths`.